Default source repos are a setting on an agent scope in @Claude's configuration, where settings inherit from organization to workspace to channel. The list determines which GitHub repos are auto-cloned into new sessions. The `config-guide` skill of the claude-tag-troubleshoot plugin describes its resolution as "first-non-empty along the chain". An agent scope that sets any value replaces its parent's list entirely, with no merging of the two, and an agent scope that leaves the setting empty inherits the parent's list.